After adding an HTTP forward proxy to an MCP tunnel stack that runs on Docker Compose in Claude Enterprise, you need to see the connection route that the tunnel client actually uses to reach Anthropic. One command, issued from the install's deployment directory, reports it:

```bash
docker compose exec tunnel-client /tunnel-client doctor --config /etc/tunnel-client/config.yaml
```

That is the tunnel client's `doctor` command, in the form that applies to Docker Compose installs.